Each time Slack pings with a result from Claude, Imani drops the grant proposal she is writing, opens the thread, tries to recall what she asked for, replies, and goes back. Six threads interrupt her six times, and the day feels shredded.

For people working with Claude Tag, Claude in Slack, the better habit is to batch reviews. Going through several threads in one sitting costs less than handling the same number spread across the day, because each return is a context reload: she has to get the work back into her head.

So Imani lets results collect and reviews all six in a single block. Claude runs as many threads as she starts, while her judgment is applied serially, which makes the cost of each return worth cutting. During the sitting she reacts ✅ to threads she considers done.